**Q: Masking a file can only make things safer, right? I want to mask one file in a folder Claude Code already hides.**

Not necessarily. Claude Code hides common credential locations, such as `~/.ssh` and `~/.aws`, from sandboxed commands by default. On Linux and WSL2, adding a `"mode": "mask"` entry to `sandbox.credentials.files` for a file inside one of those hidden directories can make the directory's other contents readable to sandboxed commands.

A mask gives commands a sentinel copy of that one file while the sandbox proxy substitutes the real value on outbound requests. So before masking a file in a hidden directory on those platforms, look at what else is stored next to it, since those neighbors may lose their default protection.